**Four ways to scale back Claude's pull request reviews**

Scaling back Claude Code Review can mean switching off a single repository, removing that repository from the list, switching off an entire GitHub organization, or shutting the feature off altogether. Billing may continue in two of these cases, because a Claude Approvals policy file is able to start reviews even when a repository's **Code review** switch or the switch under **Review** is off. All four actions are taken by an Owner or Claude Ship admin on claude.ai, in **Organization settings > Claude Ship**.